**Where AWS callers send a flagged-message request**

An organization on Claude Platform on AWS does not point its review lookups at `api.anthropic.com`. It builds the hostname from its AWS region and keeps the usual Compliance API path, ending in the ID of the flagged message. For the beta Get Review Item endpoint (`GET /v1/compliance/review/items/{item_id}`), the result is this regional URL:

```bash
curl https://aws-external-anthropic.$AWS_REGION.api.aws/v1/compliance/review/items/$ITEM_ID \
    -H 'anthropic-version: 2026-10-21' \
    --aws-sigv4 "aws:amz:$AWS_REGION:aws-external-anthropic" \
    --user "$AWS_ACCESS_KEY_ID:$AWS_SECRET_ACCESS_KEY" \
    -H "x-amz-security-token: $AWS_SESSION_TOKEN" \
    -H "anthropic-workspace-id: $ANTHROPIC_AWS_WORKSPACE_ID"
```